# Decision guide: three Claude Desktop settings where an unset key matters

In Claude Desktop's managed configuration, leaving a key out also has an effect. These three cases changed in September and October 2026.

## Where should Auto mode be offered?

Release v2.9939.2 (2026-09-24) removed the `false` default from `autoModeEnabled`.

| Goal | Value | Result |
| - | - | - |
| Code tab only | unset | Auto mode is offered, and new Code tab sessions start in it where the model supports it |
| Code tab and Cowork | `true` | The same, and Cowork offers it too |
| Neither tab | `false` | Auto mode is removed from both |

Under `true`, a Cowork session still opens by asking before each action, unless the user's last choice was "Automatically approve". On releases before v2.9939.2, an unset key counts as `false`, so those devices have no Auto mode until they update.

## When should Cowork's workspace be downloaded?

Release v2.26454.0 (2026-10-06) tied this to `disableAutoUpdates`. Unless the key is `true`, the download runs in the background instead of waiting for the first task. An administrator who sets it to `true` also gives up that background download.

## Can `inferenceGatewayAuthScheme: "sso"` stay in the profile?

The answer depends on the releases in use. Release v2.26454.0 deprecated the spelling, without an end date, and the replacement is `inferenceCredentialKind: "interactive"`.

- On v2.26454.0 or later, with `inferenceCredentialKind` unset, the old spelling is still read as `inferenceCredentialKind: "interactive"` after October 7, 2026.
- On earlier releases, October 7, 2026 is the date the old spelling stops being read, so a profile that reaches those devices cannot rely on it.